Files, the Claude Console page at `platform.claude.com/files`, is one example of a page that belongs to a workspace. Pages of that kind are where you switch workspaces on Claude Platform. Open one, then use the workspace picker in the sidebar to choose the workspace that you want to work in.